An analyst asks Claude for this week's industry news and finds it cannot search online. Her company runs Claude Desktop on third-party (3P), the mode that routes inference through the organization's chosen provider, and that provider is Amazon Bedrock.

Web search is part of 3P, but her deployment is one that needs setup. On Amazon Bedrock, and on gateways that do not forward Anthropic server tools, a web search provider has to be configured first. That missing configuration is the thing to check.

The other web and browser features in 3P are the built-in browser, Research and Claude in Chrome. Claude in Chrome has its own condition: it works with Claude Desktop on 3P only in organizations managed from the Enterprise Admin Console.